**Q: My understanding is that under the Pitch Agent's formatting rules, side-by-side boxes always have to be exactly the same height. Is that right?**

Not always. The alignment principles in `formatting-standards.md`, a reference of the Pitch Agent's pitch-deck skill in Anthropic's anthropics/financial-services repository, ask for consistent height across horizontally adjacent boxes only where content allows. Boxes that sit next to each other should also share a consistent top position and consistent internal padding. A separate list applies to boxes that are stacked vertically: these should have a consistent left margin position, bullet indentation, text start position and box width.